**Worked example: an IT operations agent on the Claude API with a large tool catalog**

An operations team is building an agent that investigates alerts. It can call tools for logs, dashboards, ticketing, deployments and many other systems, yet a single alert usually involves only a few of them. Investigations can run long. The team makes three decisions.

**Loading tools.** The first draft placed every tool schema in context at the start. The team replaces this with tool search, which fits agents with many available tools and few relevant ones per request. Claude searches the set and loads just the schemas that the alert requires.

An engineer suggests having the harness add and drop tools as the investigation moves from logs to deployments. The team rejects this, since adding or removing tools mid-session invalidates the prompt cache, which relies on a matching request prefix. Tool search appends schemas instead of swapping them, so the prefix that is already cached is preserved.

**Using a cheaper model.** Sorting log lines into categories is simple enough for a cheaper model. Switching the main loop to that model for a few turns would invalidate the cache too. The team keeps the main loop on one model and spawns a subagent with the cheaper model for the sorting. If the agent ran on Managed Agents, the subagent would be a `multiagent` roster entry.

**Surviving long incidents.** A major outage is likely to push the conversation to the context window limit or past it. The team enables compaction, which summarizes earlier context server-side into a compaction block, and reviews its `response.content` handling closely, because getting that right is critical with compaction.